**Q: I've built a few OAuth integrations but never one for Zoom. What's the recommended way to react in code when a user's token turns out to be revoked?**

The OAuth token lifecycle guide in the partner-built Zoom plugin (Anthropic's knowledge-work-plugins repository) handles it in three steps. The app checks for error code 4741, which is Zoom's "Token has been revoked" error. It then deletes the tokens stored for that user. Finally it redirects the user to re-authorize, which in the guide's example means the `/auth` route:

```javascript
if (error.code === 4741) {
  await deleteUserTokens(userId);
  res.redirect('/auth'); // Re-authorize
}
```

The guide calls this practice handling revocation gracefully, and re-authorization by the user is the action it lists for 4741.